**`claudeMdExcludes` and AGENTS.md**

`claudeMdExcludes` is a setting of the Claude Code engine that exists for user, project and local instruction files. Its reach extends to the `AGENTS.md` files read by agents-md, the built-in plugin that loads `AGENTS.md` as project instructions the way `CLAUDE.md` is loaded. The setting belongs to the engine and is separate from the plugin's own option, `instructionFiles`.